**Claude API model IDs in self-hosted agent definitions**

A Claude API model ID, such as `claude-opus-5-6`, is how an agent on a self-hosted Claude Managed Agents server names its model. The server translates that ID for the inference provider, the service that receives the model calls. As a result, one agent definition works unchanged under any provider that serves the model. A model that is newer than your server's release might need to be added to the server's settings.